**Q: What is "Office Hours with Boris Cherny"? I saw it mentioned next to DoorDash.**

"Office Hours with Boris Cherny" is an Anthropic interview series. Boris Cherny, the creator of Claude Code, talks with technical leaders about what is changing for their teams as they rethink how they work with AI. The conversations cover how those teams build with Claude Code, how they approach organization design, and the shifting workflows that come with it. The DoorDash connection is one installment, titled "Building the case for leaders who ship with DoorDash," in which Cherny interviewed Andy Fang, DoorDash's co-founder and CTO. It appeared as a Q&A with a full transcript among the customer stories on claude.com.